Priya runs engineering for a small product team, and every time the underlying model changes she wants to know within a working day whether output got better, slower or more expensive. She looks for an example of someone who measured all of that at once.

One is described on the Code w/ Claude Tokyo session page at claude.com/code-with-claude/session/tyo-ext-evals-for-taste. An eval is a test of a model's output. According to the session description, the system presented there was rubric-driven, meaning output was judged against set criteria, and replayable, meaning the tests could be run again. It was built from real user projects.

The description lists five kinds of signal that the system returned: quality, cost, latency, errors and tokens. It puts the turnaround at under 6 hours per model change, which fits the one-day window that Priya has in mind.